An IT administrator, Henrik, provisions fresh developer machines with a script. The line that installs an add-on from Anthropic's own catalog works on his laptop, but on a brand-new machine Claude Code doesn't yet know about that catalog.

The difference is that Claude Code adds Anthropic's official plugin marketplace the first time someone starts an interactive terminal session. On a machine where no one has opened an interactive Claude Code session yet, the official marketplace isn't registered. A script that installs from it has to add the marketplace before the install:

```bash
claude plugin marketplace add anthropics/claude-plugins-official
claude plugin install commit-commands@claude-plugins-official
```

The first line registers the marketplace from its GitHub repository, and the second installs the `commit-commands` plugin from it. Henrik's laptop never needed the first line because he had already used Claude Code interactively there.